**How does Gradial's CEO link model quality to what the company can automate?**

Doug Tallmadge, co-founder and CEO of Gradial, ties it to reasoning. In Anthropic's case study on Gradial's use of Claude Opus 4.7, he said: "The better the model's reasoning, the more complex the tasks we can automate." Gradial is an AI-native platform that executes enterprise marketing operations such as content authoring, asset tagging, governance and QA. The case study reports that the scale of what was possible grew rapidly as reasoning improved with Claude Opus 4.6 and 4.7. Tallmadge described the effect on Gradial's work in these words: "Workloads that weren't feasible previously became possible."